**The model ID `claude-sonnet-5-6` and the support check**

`claude-sonnet-5-6` is the model ID that Messages API code sends to use Claude Sonnet 5.6. Updating it is required from every starting model: Claude Sonnet 5.5, 5, 4.6, 4.5, or 4, and Claude Haiku 5.5 or 4.5. Along with the change, confirm that your platform, deployment, region, SDK, and any gateway support the model. Run the updated code in a development environment, and switch production traffic only after that test. Claude Managed Agents has its own steps for moving an agent to a new model.